An administrator who wants Office agent traces showing who the user was, which MCP servers were involved and which files were uploaded needs the Claude.ai Enterprise (OAuth) deployment mode. That mode exports the full audit trail to a custom OpenTelemetry collector, with `user.email`, `user.account_uuid` and `organization.id` among its attributes. Organizations that run the Microsoft Office add-in against Amazon Bedrock, Google Vertex AI or a gateway can also export to their own collector. Their mode is called direct provider, and its export is limited to the core audit trail.